Each operation on a memory store in Claude Platform on AWS is checked against an AWS IAM action with the `aws-external-anthropic` prefix. Setting up a store (`POST /v1/memory_stores`) needs `CreateMemoryStore`, and enumerating stores (`GET /v1/memory_stores`) needs `ListMemoryStores`. Archiving one (`POST /v1/memory_stores/{id}/archive`) calls for `ArchiveMemoryStore`, and removing one (`DELETE /v1/memory_stores/{id}`) calls for `DeleteMemoryStore`. Editing the store (`POST /v1/memory_stores/{id}`), writing the memories in it, and redacting a memory version are grouped under `UpdateMemoryStore`.